**Forwarding 25% and 50% updates together**

*Hey all! My worker emits progress events, and sometimes two pile up before I call the Claude Messages API, so I append both as running results for the same async tool call. Allowed?*

That fails with a 400, `each tool_use must have a single result`. An async call can take several results, but any two results for one call need a response from Claude between them in `messages`. Two progress updates in a row break that rule. Replace them with one block that has both outputs and the newer result's `status`.

Watch for a quieter trigger too. If you leave a response from Claude out of `messages` because it was empty or because `max_tokens` cut it off, the results on either side end up adjacent.